Waiting an hour did not help. Agronomists at a greenhouse-automation company still get failures whenever Claude calls the sensor-history tool, and the trouble began the moment a colleague had a certificate entry revoked. The tool sits behind a Claude Enterprise MCP tunnel, and one install was still using the revoked certificate authority (CA).

Requests on such an install fail immediately after revocation and go on failing until one of two things happens. Either an Owner (an Owner or Primary Owner) adds that CA again, or you replace the CA.

To avoid a repeat, print the CA fingerprint for each install before the next revocation request and match its 64 hexadecimal characters against **Certificates** on the tunnel's page. On a release before 3.0.0, the fingerprint comes from your Anthropic account team, and no certificate should be revoked until you have it.